Opening the updated version of Claude Desktop on a Mac for the first time brings up a prompt about enabling shortcuts. A user who checks **Turn on shortcut**, clicks "Continue" and then double-taps the Option key as a test should see a text box for starting a new chat with Claude. Those steps set up the chat shortcut for quick entry, the feature that reaches Claude from any app on macOS 12 or later.